Nadia's media company filters its Claude traffic with an Amazon Bedrock guardrail. She adds a second AWS destination to `gateway.yaml`, expecting the same filter to cover it, and the Claude apps gateway no longer starts.

The upstream she added uses the `mantle` provider, which sends inference to Amazon Bedrock's Mantle endpoint. The gateway doesn't apply a Bedrock guardrail to requests it sends to Mantle. It also refuses to start if a `mantle` upstream is listed while any `bedrock` upstream sets `guardrail`, which is what Nadia hit. She has to choose between keeping `guardrail` on her `bedrock` upstreams and listing the `mantle` upstream.

A version condition applies as well: the `mantle` provider requires Claude Code v2.1.283 or later on every gateway replica, so one older replica has to be upgraded before she uses it.